"It's the same agent, only on our boxes, so it should cost us no extra effort," a product manager at a pet-adoption marketplace writes in a proposal. The engineer reviewing it wants to list what the team would really take on.

The proposal describes self-hosted Claude Managed Agents, in which you host the service and the sandboxes instead of Anthropic. Its price is operational. The team would have to:

- run and secure a server,
- run and secure that server's database,
- run and secure the sandboxes where the agent's tools execute,
- install each release itself.

There is also a functional gap: some features exist only on the hosted service that Anthropic runs. The team should check the differences from the hosted service before deciding. If all it needs is for tools to run on its infrastructure, self-hosted sandboxes leave the service with Anthropic.